**Webhooks in Breezy HR MCP**

*Question:* I've wired up a fair number of integrations, and I seem to remember that the Breezy HR MCP plugin lets Claude both set up and remove webhook endpoints. Have I got that right?

*Answer:* You have. Breezy HR MCP, the Claude marketplace plugin that connects Claude directly to a Breezy Hire instance, includes two webhook tools, one for each of those operations:

```
create_webhook_endpoint
delete_webhook_endpoint
```

The first creates a webhook endpoint and the second deletes one. On the marketplace page they appear in the same tool list as the plugin's tools for hiring records, such as `add_candidate`, `add_position`, `get_candidate` and `get_pipeline`.